After a missed finding, a security lead discovers that someone loosened the scanner's ignore rules months ago. Nobody can say who made the change, and her team never saw it. She wants a process that leaves a history and includes her people.

The Claude Code Security Reviewer documentation gives two recommendations for custom false positive filtering instructions, the text file that tells the action how to filter out findings that are not real vulnerabilities. Under "Version control", it advises tracking changes to the instructions alongside the code. Under "Team review", it advises having the security team review and approve them.

The documented example path, `.github/false-positive-filtering.txt`, sits inside the repository, so she keeps the file there and has her team approve it. The workflow refers to it through the `false-positive-filtering-instructions` input.